**I never created this agent, so where's its prompt?**

*Okay, slightly confused. My Claude Managed Agents workflow run has threads powered by agents I didn't configure. I assumed their system prompts were hidden internals. Are they?*

They are readable. A dynamic workflow, the plan your agent writes for a run in Claude Managed Agents (beta), can define agents of its own. For such an agent, the system prompt the workflow gave it is in the `system` field on the thread's `agent`. No paid turn is needed to read it. Pair that prompt with the thread's first input, the `agent.thread_message_received` event on the thread's own stream, and you have both things the workflow gave that thread: its standing instructions and the task it began with.